With no wallets onboarded, Tres Finance has nothing to collect, and the `internalAccount` GraphQL query shows this in its result:

```
totalCount: 0
```

Claude's instruction in that case is to tell the user to add wallets first, refer them to the `tres-wallets-upload` skill, and stop. A failed call to the `get_viewer` authentication tool also ends the flow, with Claude reporting that the TRES MCP is not connected. Both stopping rules are set by `tres-data-collection-commit`, the TRES Finance plugin skill for Claude Code that triggers on-chain data collection.